**Bringing another folder into a Code tab session**

When Claude needs an extra folder in a local or SSH session of the Claude Desktop Code tab, timing decides the method. Mid-session, click the **+** beside the prompt box and choose **Add folder**, keeping in mind that Claude then works in the real folder with no isolated Git worktree. Ahead of time, create or edit a saved environment, list the folder under **Folders**, and launch the session from that saved environment.